Novasol, a holiday home search plugin in the Claude marketplace, works from details that the traveler gives Claude: where they want to go, when, how many guests, their budget and any must-have features. Its listing says the plugin then surfaces a ranked carousel of matching homes. Each home appears with its name, location, price, review score, bedroom count and pet policy.